**Q: I've been reading `transcripts_storage = { internal = {} }` as "Anthropic holds the transcript copies for me." Have I got that right?**

A: No. For `inference_data_privacy.transcripts_storage` on `anthropic_beta_workspace`, `internal` means no External Storage, so no copies are made. This argument of the Anthropic Terraform provider sets where copies of the Workspace's transcripts and its cases go. Cases are Anthropic's safety findings about those transcripts.

To get copies, use `external`, which sends them to the External Storage that `external_storage_id` names once the attach takes effect:

```terraform
transcripts_storage = { external = { external_storage_id = "estrg_..." } }
```

This needs `efs-2026-10-01` in `betas`, and Anthropic must have enabled your organization for External Storage. If you leave the argument out, a new workspace gets `internal` and an existing workspace keeps its value.